A paralegal at a logistics company ran a subpoena through Claude yesterday and now needs to find the write-up so she can forward it to the general counsel. She does not remember where it went.

The subpoena-triage skill, part of the litigation-legal plugin in Anthropic's claude-for-legal repository, saves its triage memo in Step 8 of its workflow to a fixed location:

```
~/.claude/plugins/config/claude-for-legal/litigation-legal/inbound/[slug]/triage.md
```

Here `[slug]` is the short identifier for that subpoena, so she should look under `inbound/` for the matching folder. When she opens the file, the first thing on it is a work-product header. That header is drawn from the `## Outputs` section of the plugin config, and it differs according to the user's role, so her copy may not be headed the same way as one produced for a user in a different role.